# Customer quote and internal cost sheet compared

Step 8 of the `quote-build` skill in Anthropic's Claude for Manufacturing plugin produces two documents for each make-to-order job. Each has its own delimiters so that neither can be mistaken for the other.

```
=== CUSTOMER QUOTE — SENDABLE ===
…the quote, and only the quote…
=== END ===
```

The second block opens with `=== INTERNAL COST SHEET — NOT FOR CUSTOMER ===` and closes with `=== END ===`.

**Purpose.** The customer quote, written in the plant's template, says what was quoted and leaves out how it was estimated. The internal cost-basis sheet is what the estimator keeps and defends.

**Assumptions.** In the customer quote these name the drawing revision priced to and the tolerances as read, and they present any capability flag as a statement of scope. An assumption that exposes pricing policy, such as which margin rule applies to which customer, is internal and must stay out of the quote.

**Rates.** The internal sheet shows each rate's value beside its source: `MFG_LABOR_RATE`, *plant profile, confirmed by <name> on <date>*, or *plant profile, placeholder*.

**Hours and evidence.** The internal sheet holds the buildup with every source and the hours per operation. Each operation shows its rung (its level on the skill's ranked ladder of hour sources), path, cutting data basis, setup and run, range, variance and drivers. The comparables and the figures block sit there too.

**Margin.** It is applied under the plant's configured rules and shown as a separate line, never buried, because a negotiating estimator has to see exactly how much room exists. That line appears on the internal sheet only.

**Everything else.** Notes to the estimator that fit neither document go outside both blocks. Cost narrative without a delimiter does not qualify as a cost sheet.